**Telling an SSH rule from a database or HTTP rule**

Rules in a Claude Code agent proxy profile are not limited to web requests. One may apply to `"ssh"` connections, another to `"postgres"` or `"mysql"`, and others to `"tcp"` or `"http"`; the value can also be `"unspecified"`. When the Compliance API logs a rule's creation as `ccr_agent_proxy_rule_created` in the feed at `GET /v1/compliance/activities`, the connection kind is reported in the field named `protocol`.